`confirm` is a `(ctx) => boolean` option of the Anthropic TypeScript SDK's beta browser toolset (`browser_toolset_20260801`) that is asked before every call. Left unset, nothing is asked. Only `true` approves. Any other answer refuses the call, and so does an exception; throw `ToolError` to choose the wording of the refusal. Return `true` for members you don't gate. `askUser` below is your own way of asking a person.

```ts
import type { BetaConfirmContext } from '@anthropic-ai/sdk/helpers/beta/toolsets';

export async function confirm(ctx: BetaConfirmContext): Promise<boolean> {
  if (!['javascript_exec', 'file_upload'].includes(ctx.member)) return true;
  return askUser(`Allow ${ctx.member}?`);
}
```

A real prompt also shows the page and input, escaped.